**When the response clock starts on a review case, and how changes show up**

The period for answering a compliance review case runs from the moment Anthropic sends it. In the Claude API's beta List Review Cases response (`GET /v1/compliance/review/cases`), that moment is stored in `created_at`. Later activity is tracked in a separate timestamp. It is set when the case is sent, and it changes again when the case closes or when Anthropic issues a notice about it. That second date-time field is `updated_at`.